Which actions will arrive, and how many? A developer writing a car-rental extension bot is sketching the switch statement that turns Claude's requests into steps on rental websites, and she wants to size the work first.

Claude's browser use tool, declared as `browser_toolset_20260801` in the Messages API `tools` array, is a set of member tools, each one a separate action that Claude can call by name. Among them are `navigate`, `read_page`, `left_click`, and `screenshot`. The default set contains 27 members. Four further members are optional and appear only once they are enabled, which brings the full count to 31.

Her switch statement should therefore plan for 27 member names at the start. It grows by up to four only if she turns on optional members, and her application executes each call in its own browser.